**Q: How much of Claude Managed Agents can live on our own servers: only the part that executes commands, or everything?**

Either one. Claude Managed Agents (beta) offers two distinct kinds of self-hosting.

With **self-hosted sandboxes**, execution happens on infrastructure you control. This option is meant for compliance or data-residency requirements, and you select it through the environment, the configuration for where sessions run.

With **self-hosted Claude Managed Agents**, the whole Managed Agents service runs on your own infrastructure.

The names are close, so keep them apart when planning. The distinction affects data retention: Managed Agents is not eligible for Zero Data Retention (ZDR), and the one exception is self-hosted Managed Agents under Legacy ZDR, where you store the session data yourself.